Results from the /funder-and-grant-research skill in Claude for Nonprofits, used in Claude Cowork, should be checked before anyone acts on them. The user follows the source link for each funder, makes sure Claude's summary matches the funder's website, and removes any funder that doesn't match. Each deadline should be confirmed on the funder's website before planning around it, because deadlines and priorities change. Finally, the user reviews the details Claude couldn't confirm and asks the funder about any that aren't on its website.